The Migration to AWS plugin, listed in the Claude plugin marketplace on claude.com, takes its Amazon Web Services (AWS) prices from current published pricing. Its listing attaches a warning to this: "AWS pricing is based on current published pricing and may vary over time." An estimate the plugin produces therefore reflects the prices AWS had published when the estimate was made.